**Preambles: four controls and a cleanup step**

A preamble is introductory text ahead of the real answer. Claude 4.6 and later models and Claude Mythos Preview reject the last-turn prefill (a partial assistant message) once used to skip it, and four controls take its place: a direct system prompt instruction, output inside XML tags, structured outputs, and tool calling. The instruction can read:

```text
Respond directly without preamble. Do not start with phrases like 'Here is...', 'Based on...', etc.
```

If one occasionally slips through, post-processing code can strip it.